To give a model financial skills on a platform other than Claude, the skill text has to be loaded as persistent context. A platform with a system prompt or persistent instruction layer takes the text pasted in, and one with file-based knowledge retrieval takes an uploaded file. Either route works, with no special formatting or tooling, because each skill in the S&P Global Plugin is an ordinary markdown file.